Grading is the recurring cost of an eval, according to the Claude Cookbook recipe "Building evals" (March 3, 2024). It is incurred every time the eval is re-run, in perpetuity, and an eval is likely to be re-run a lot. Writing the questions and golden answers (the reference answers that Claude's outputs are compared to) is typically a one-time fixed cost, since they very rarely need rewriting. The recipe concludes that quick, cheap grading belongs at the center of eval design choices.